**Refreshing git data every 5 seconds in a Claude Code status line**

Five seconds is how long the git-caching example for Claude Code's status line (the script-driven bar at the bottom of the interface) trusts its stored results. Two conditions trigger fresh git commands: a missing cache file, or a file older than 5 seconds. A file that exists and is recent enough is simply read, with no git call. The script keeps this limit in a variable of its own named `CACHE_MAX_AGE`. In Node.js the declaration is:

```javascript
const CACHE_MAX_AGE = 5; // seconds
```